Letting the map's checkers simply inherit the session default model is a deviation that has to be logged; the Model plan names which model they should use. Verification of the dependency map is done by two of these checkers at once, with no shared context and no shared files in their samples. The Claude Code Migration Kit's prompt `prompts/01-dependency-map.md` calls them skeptic reviewers.